**What should happen when my custom tool throws during a Claude Managed Agents run?**

*Right now the exception escapes my C# event loop. How do I tell the agent that the tool broke?*

Catch the exception and report it as the tool's result. Send the usual `BetaManagedAgentsUserCustomToolResultEventParams` with `IsError` set to true and text that names the tool and the error. The agent reads that text, so write it for the agent. `RunCustomTool` below is your own function, taking the tool's name and input.

```csharp
Task Send(BetaManagedAgentsEventParams e) =>
    client.Beta.Sessions.Events.Send(session.ID, new() { Events = [e] });

Task Run(BetaManagedAgentsAgentCustomToolUseEvent call)
{
    string text;
    bool failed = false;
    try { text = RunCustomTool(call.Name, call.Input); }
    catch (Exception ex) { (text, failed) = ($"{call.Name} failed: {ex.Message}", true); }
    return Send(new BetaManagedAgentsUserCustomToolResultEventParams
    {
        CustomToolUseID = call.ID,
        Content = [new BetaManagedAgentsTextBlock { Text = string.IsNullOrEmpty(text) ? "(no output)" : text }],
        IsError = failed,
    });
}
```

Managed Agents is a beta API under `client.Beta`.